**`sshTransport` and `sshClientPath`**

`sshTransport` and `sshClientPath` are settings in Claude Desktop on third-party (3P) that choose the SSH client that devices use for SSH remote sessions. In such a session, the Claude Code engine runs on another machine while the interface stays on the user's device. Claude Desktop reaches that machine through either the device's OpenSSH client or its own built-in SSH client. SSH remote sessions require Claude Desktop 1.40609.0 or later and stay off until hosts are allowed with `sshHostAllowlist`.